**Q: Our policy on Claude Platform on AWS denies `aws-external-anthropic:Delete*`, yet a role just deleted a vault credential. How?**

Deleting a credential counts as updating its vault. Every write to an individual credential maps to the `UpdateVault` IAM action:

```text
POST   /v1/vaults/{id}/credentials
POST   /v1/vaults/{id}/credentials/{id}
POST   /v1/vaults/{id}/credentials/{id}/archive
DELETE /v1/vaults/{id}/credentials/{id}
```

Those routes create, update, archive and delete a credential, in that order. Because the action name starts with `Update`, a deny on `Create*`, `Delete*` or `Archive*` still leaves a role that has `UpdateVault` able to create, delete and archive credentials. `DeleteVault` applies only to `DELETE /v1/vaults/{id}`.

To shut every write route under `/v1/vaults`, deny all four of `CreateVault`, `UpdateVault`, `ArchiveVault` and `DeleteVault`.